**Checking which of your Claude connectors had only light review**

To see which connectors in Claude come from third-party developers with screening but no in-depth review by Anthropic, a user can open their connectors list at claude.ai/customize/connectors/yours or browse the Connectors Directory. In both places these connectors are marked with the word **Community**. Anyone unsure how to interpret that marking can open the connector's page, where Claude gives an explanation of the Community label.